A structural biologist drafting a talk needs one sentence that explains why an instrument used by few people still matters. The Optimization Function Selection skill in Anthropic's bio-research plugin, which helps scientists state how their project should be judged, shows how to do this with cryo-EM tomography. Although the technique scores LOW on how widely it is used, the skill assesses it as high impact, with the reasoning "Extreme criticality for niche = high impact." For communication it suggests the line "Enables 3D visualization of molecular machines in native cellular context." The verb "enables" is one of the words the skill associates with technology projects, alongside "provides" and "makes it possible to." The biologist can model his opening on that sentence by naming the capability that his instrument gives its specialized users.